Google Drive and Slack are native Claude integrations in Tribe AI's Brand Voice plugin, so neither needs an MCP connector install. They become available as tools when the user connects them in Claude Desktop or Cowork. Google Drive supplies shared brand documents, style guides, marketing materials, and Google Docs and Slides. Slack supplies brand discussions, channel searches, pinned brand guidelines and informal voice patterns.